**Q: Every new hire types the same three SSH servers into Code by hand. Can I push those connections to everyone in Claude Desktop on 3P?**

Yes, with the managed key `sshConfigs` ("SSH connections", an array of objects, since version 2.42304.0). The connections you list are offered to everyone in Code's environment menu. In Code, users can select them but cannot edit or remove them, and they can still add connections of their own.

Listing a server in `sshConfigs` doesn't authorize it. Every connection is still checked against `sshHostAllowlist`, the key that turns on SSH sessions for given hosts. While that list allows no host, Code offers none of your `sshConfigs` entries. A value delivered by a bootstrap server may also need the user's approval.